A research agent that leads its own team in Claude Managed Agents (beta) can't double as a worker for a different agent. It can't appear in that agent's roster of delegates, and it can't be listed in that agent's `workflows.predefined_agents` for dynamic workflow runs. What disqualifies it is one field in its configuration, and both of the field's types have the same effect. An agent meant to serve as a worker must not have `multiagent` set.